**Where the Zoom Cobrowse SDK's methods and events are documented for Claude**

A developer who wants the initialization call, config options, methods and events of the Zoom Cobrowse SDK in one place can find them in Anthropic's GitHub repository `anthropics/knowledge-work-plugins`. Under `partner-built/zoom-plugin` sits the Zoom plugin, which helps plan, build and debug Zoom integrations. One of its skills is named `cobrowse-sdk`, and that skill carries the API reference as `references/api-official.md`. The file also links to Zoom's own SDK Reference at https://developers.zoom.us/docs/cobrowse-sdk/sdk-reference/.